A time window on the Claude Enterprise Compliance API's list of remote sessions (cloud Cowork sessions and Claude Tag sessions, for example) is expressed with RFC 3339 timestamps. The cURL call below, authenticated with a Compliance Access Key, sets only a lower bound:

```bash
curl --fail-with-body -sS -G \
  "https://api.anthropic.com/v1/compliance/apps/sessions/remote" \
  -H "x-api-key: $ANTHROPIC_COMPLIANCE_ACCESS_KEY" \
  -H "anthropic-version: 2026-10-21" \
  --data-urlencode "created_at.gte=2026-06-01T00:00:00Z" \
  --data-urlencode "limit=100"
```

Lower bounds use `gte` or `gt`, and upper bounds use `lt` or `lte`. Together these four are the `created_at` range parameters.